**Q: I've got a Mac that's still on a macOS version older than Ventura. Can it run the September 2026 releases of Claude Desktop?**

Not v1.49585.0 or the releases after it. Claude Desktop v1.49585.0, released on 2026-09-08, made macOS 13 Ventura or later a requirement. That release also updated the app runtime, the framework the desktop app runs on, to Electron 44 (Chromium 152). To use v1.49585.0 or a later version of Claude Desktop on that Mac, its operating system has to be upgraded first, and macOS 13 Ventura was the minimum that release set.